**Q: When `claude plugin eval` runs a case, does it reuse my current Claude Code conversation? What's going on under the hood?**

Your conversation isn't reused. Each run of a case gets its own fresh Claude Code session, which is isolated and non-interactive and has your plugin loaded. Claude Code sends the case's prompt into that session and lets Claude work. The work ends when Claude finishes or when it reaches the case's turn limit or time limit. Grading comes afterward: every grader, meaning a pass/fail check attached to the case, inspects the final reply, the transcript, or a file that Claude created, and returns a pass or a fail.